Before a rollout of Claude Code to sixty developers, a platform manager named Kofi writes down what he wants. Anthropic should not keep the team's prompts and replies, yet he still wants to control spending for each person, see how the tool is used, distribute settings centrally and review a record of activity. He suspects he will have to give up one half of the list.

Zero Data Retention (ZDR) on Claude for Enterprise provides both halves. Enterprise customers use Claude Code without Anthropic storing prompts and responses after the response returns, except where needed to comply with law or combat misuse, and they have access to cost controls per user, the analytics dashboard, server-managed settings and audit logs.

Kofi should know that the dashboard shows ZDR organizations usage metrics only. ZDR is limited to qualified accounts, and Anthropic must enable it.